# Server requests nested inside client requests: MCP SEP-2260

In the Model Context Protocol (MCP), a client sends requests such as `tools/call`, `resources/read` and `prompts/get` to a server. A server can also send requests back to the client. SEP-2260, titled "Require Server requests to be associated with a Client request", governs when three of these server requests may be sent.

The proposal was created on 2026-02-16 by the MCP Transports Working Group, with Caitie McCaffrey as sponsor. It is a Standards Track proposal with Final status. Its text is kept as a historical record of the accepted design, so later protocol changes do not appear in it, and the current MCP specification and changelog are authoritative.

## The rule

A server must send `roots/list`, `sampling/createMessage` and `elicitation/create` only in association with an originating client-to-server request, for example while it is processing a `tools/call`. Logically, each such request MUST be associated with a valid client-to-server JSON-RPC Request Id, although the MCP Data Layer did not enforce this when the proposal was written.

## Why these three requests

Each was designed to work reactively, nested within another MCP operation:

- **Sampling** (`sampling/createMessage`) lets a server ask for LLM assistance while it handles a tool call, resource request or prompt.
- **Elicitation** (`elicitation/create`) lets a server collect further user input that it needs to finish an operation.
- **List roots** (`roots/list`) lets a server identify shared storage locations.

## What users and clients gain

With the association in place, users can see that sampling or elicitation occurs because they started an action and does not arise spontaneously. The security surface also shrinks, because the client knows the scope in which the requested information will be used and can make a better-informed choice about providing it.